Resetting sampling parameters to their default values is not enough on API version `2026-10-21`: there, any value is rejected by Claude Haiku 5.5, so the parameters have to be removed from the request. Outside that version, it is non-default values that trigger the 400. Anyone porting code from Claude Haiku 4.5 should also strip out `budget_tokens` and any assistant prefill, since Claude Haiku 5.5 answers each of them with a 400 as well.